Is there a 5-generation Haiku that reads images? Yes, `claude-haiku-5-5`. The other four families each contribute three IDs from that generation. Sonnet has `claude-sonnet-5`, `claude-sonnet-5-5` and `claude-sonnet-5-6`, and Opus has `claude-opus-5`, `claude-opus-5-5` and `claude-opus-5-6`. Fable offers `claude-fable-5`, `claude-fable-5-1` and `claude-fable-5-2`, while Mythos offers `claude-mythos-5`, `claude-mythos-5-1` and `claude-mythos-5-2`, with `claude-mythos-preview` supported alongside them. The feature that lets all of these take pictures as input is Claude vision, and its status is stable.